The founder of a twelve-person architecture studio is the Primary Owner of its Claude Team plan. A competition deadline falls in mid-December 2026, and she doesn't want the staff's tools changing in the final week.

The change to plan for is the new version of Claude projects, a public beta in which Claude runs parallel threads from one conversation. On Team plans, Owners and Primary Owners can turn it on. In eligible Team organizations, it also starts turning on by default December 9, 2026, unless an Owner or Primary Owner keeps it off before then.

To hold it back, she clicks "Keep disabled" before December 9, 2026. If she would rather let the studio try it ahead of that date, she can turn on Project coordinator herself.